A QA lead caps her automated Claude Code runs at a few turns so they stay short. Her mod asks Claude for extra checks and spawns helper agents, and partway through its calls come back with `the run reached its --max-turns limit`, sooner than she counted.

In a `claude -p` run or an Agent SDK session, turns from a mod's prompts and from the subagents it spawns count toward `--max-turns` or the Agent SDK's turn limit. The mod's prompts are refused at the limit from Claude Code v2.1.299, and spawned subagents' turns count from v2.1.304.

For more turns, she starts the run with a higher limit. If she can't change it, the mod should stop making the refused call. The refusal isn't always permanent: when the run takes another prompt from the user or the SDK application, the turn count resets and the run accepts the mod's calls again.